**Q: What does the customer record for A-2201 actually show in the Agent SDK workshop's account-intelligence breakout?**

Four signals appear in `customers.json` for A-2201 (Pelledryn Data Sciences), and all of them are positive:

- Usage is up 40% quarter over quarter.
- 22 of 25 seats are active.
- The December quarterly business review (QBR) was positive, calling the platform "essential to their workflow".
- There are zero open support tickets.

These are only the surface signals in this breakout of Anthropic's Agent SDK workshop (anthropics/agent-sdk-workshop). They do not reveal that the account's executive sponsor is leaving, which is recorded separately in `tickets.json`, so an assessment based on them alone wrongly concludes that the account is strong.